At a public library's recommendation desk, visitors describe a novel they loved, and a Ruby program asks Claude for similar titles. The screen stays empty until the whole reply is finished, so the librarian who maintains the program added a fake typing animation that replays the finished text. She would rather show the words while they are really being generated.

That is called streaming, and the Anthropic Ruby SDK offers it through `client.messages.stream`. The method takes `model:`, `max_tokens:` and `messages:`, and returns a stream object with helper methods.

```ruby
stream = client.messages.stream(
  model: :"claude-opus-5-6",
  max_tokens: 64000,
  messages: [{ role: "user", content: "Suggest novels similar to Middlemarch" }]
)

stream.text.each { |text| print(text) }
```

The `text` helper yields the reply in pieces. Passing `stream: true` to `client.messages.create` is not an alternative in Ruby, because that call raises `ArgumentError`.